**Q: doc-extract setup steps? Dependencies?**

Setup for the doc-extract skill in Anthropic's Claude for Healthcare plugin is a one-time install from the skill's directory:

```bash
cd <this skill dir> && bun install
```

That command pulls two packages. The first is liteparse, published on npm as `@llamaindex/liteparse`. It provides the `lit` bin, and doc-extract uses it for PDF, DOCX, XLSX and PPTX files, with OCR (optical character recognition) included. The second is `rtf-to-text`, which doc-extract uses for RTF files. The install only needs to be run once.